**Q: Is the effort default `high` on every Claude model? I never set it and figured I was getting the same behavior everywhere.**

No, the default on the Messages API varies by model. Claude Opus 5.5 defaults to `medium`, while Claude Sonnet 5.5 and Claude Fable 5.2 default to `high`. Leaving it unset therefore gives you different levels as you change models.

The effort parameter governs three things: how much the model thinks, how much it calls tools, and how much it verifies its own work. Turning it down usually lowers the cost per task and often speeds up the response. The accuracy you lose has no fixed size, since it depends on both the task and the model, so measure it on your own workload.